**Q: If I disconnect an app from Claude for a while, what happens to the Home Screen widget that depends on it?**

A custom widget in Claude for iOS (beta on Pro, Max, and Ultra) that uses the app loses its saved data when you disconnect the app or turn off its connector.

It's a little different when the widget gets that app's content from a scheduled task. Such a widget loses its data if Claude also listed the app in the widget. Disconnecting doesn't stop the task, which keeps running. Once you connect the app again and open the Claude app, the task's last content comes back.